Preparing a lunchtime talk, a team lead needs one sentence to explain to colleagues how Claude can hold expertise in many areas without carrying all of it in every conversation. Anthropic supplies that sentence in "Improving frontend design through Skills" (November 12, 2025), calling it the essential mental model for Claude Skills: "skills are prompts and contextual resources that activate on demand, providing specialized guidance for specific task types without incurring permanent context overhead."

Permanent overhead is what results from stuffing instructions for many different tasks into the system prompt, where each request carries them all. Anthropic says Skills solve this by making effective prompts reusable and contextual. A design prompt that worked once can be saved as a skill and used again, and it enters the context window when a design task comes up.